It takes two API calls, in a fixed order, to get a file in front of Claude through the Files API with the Anthropic Rust SDK. The file travels first, and the response supplies an `id`. A message follows, carrying a content block that names the `id`. The upload step is `client.files().upload(upload).await?`, and the message step is `client.messages().create(params).await?`.

```rust
let file = client.files().upload(upload).await?;
let question = MessageParam::user([
    DocumentBlockParam::from_file_id(&file.id).into(),
    ContentBlockParam::text("What are the main findings?"),
]);
let params = MessageCreateParams::new("claude-opus-5-6", [question], 16000);
println!("{}", client.messages().create(params).await?.text());
```